**`configs` (browser toolset, Anthropic Python SDK)**

`configs` is the option of `browser_toolset_20260801` that turns a member on or off. A member is one tool of the toolset, such as `navigate` or `read_console`. The value has the shape `{"<member>": {"enabled": bool}}`. When `configs` is left unset, four members stay off: `file_upload`, `read_console`, `read_network` and `javascript_exec`. Two of them, `javascript_exec` and `file_upload`, cannot be enabled unless the toolset also has a `confirm` callback, which approves or refuses calls. The toolset is used through `client.beta.messages`.

```py
# MyBrowser is your subclass of BetaAbstractBrowserToolset20260801
browser = MyBrowser(backend, configs={"read_console": {"enabled": True}})
```